# Questions and Answers: What outreach-composer Takes from Connected Tools

`outreach-composer` is a skill in Anthropic's Small Business plugin (repository anthropics/knowledge-work-plugins) that writes prospect outreach and follow-up sequences in the owner's voice. It learns that voice from sent mail, grounds each message in something specific about the prospect, queues every send for approval, and logs each touch to the CRM.

**What does it use Gmail or Microsoft 365 for when learning a voice?**
If no voice profile (the saved record of the owner's writing habits) exists yet, Claude pulls 15 to 30 of the owner's own sent messages to customers and prospects. The skill rates this the best source by a wide margin. Claude must first confirm that the mailbox is the owner's, per `../../shared/tenant-scope.md`, as sent mail from another tenant would teach the wrong voice.

**What other evidence can teach the voice?**
HubSpot supplies logged emails and notes. The owner's website and published writing are weaker but real, and three pasted emails the owner was happy with also work. Given no sample at all, Claude says so and asks for three, because a guessed voice produces generic copy.

**What do Apollo and Clay add?**
When connected, they fill in role, tenure, company size and tech stack. Such detail can make a thin hook (the specific reason for writing to a prospect) usable, but it is enrichment data and never a hook alone.

**Does the skill need a mail connector?**
It does not. Without one it runs draft-only, and the copy can be pasted anywhere.

**Is a whole campaign required?**
One message is enough. The skill applies whenever outreach copy is the deliverable, whether the owner says "draft a follow-up" or "I need a sequence for this list."